**Can I register a wildcard callback URL for Claude Platform OAuth?**

*We have many preview hosts, and my local server picks a random port. I assumed a pattern or a shared prefix would cover all of them.*

For the preview hosts, no. Claude Platform OAuth, a beta service, requires the `redirect_uri` in a request to be an exact match for a URI registered on your app. Wildcards and prefixes aren't matched, and each app can register at most 10 redirect URIs, so every preview host you use as a callback takes one of those slots.

Your local server has a way out. The single exception is a local-development URI registered with an asterisk where the port goes, which then matches any port:

```text
http://localhost:*/callback
```